**api-engineer (Postman plugin)**

`api-engineer` is included in the Postman plugin for Claude. The listing says to use it when adding or changing the behavior of an HTTP API that a service exposes. As examples of such behavior it names an endpoint, the shape of its request or response, status codes, auth, and limits. The size of the change does not matter: the description applies "however small the code edit".